# Team runbook: who resolves GitHub access messages in Claude Code

Before a command like `/autofix-pr` creates a cloud session, Claude Code checks Claude's access to the repository on GitHub. If an organization policy blocks Claude, Claude Code halts and identifies the policy, and the developer reruns the command after the block is resolved. A missing GitHub connection has its own message.

| Message begins with | Who acts | Action |
| :- | :- | :- |
| "GitHub isn't connected to your Claude account" | The developer | Run `/web-setup` to connect the GitHub CLI login, or connect an account at https://claude.ai/connect-github, then rerun a minute later |
| "Your GitHub organization requires single sign-on" | The developer | Sign in to the organization with single sign-on on GitHub, then reconnect as described below |
| "Your GitHub organization has an IP allowlist that is blocking Claude" | An owner of the GitHub organization or enterprise | Allow Anthropic's outbound IP addresses |
| "Your GitHub organization's identity provider (Microsoft Entra ID) has a Conditional Access policy" | The GitHub Enterprise or Microsoft Entra ID administrator | Allow Claude in that policy |

**Reconnecting for single sign-on.** Once signed in on GitHub, open the Connectors page at claude.ai/customize/connectors. Disconnect GitHub, connect it again, click **Authorize** beside the organization when GitHub prompts, and try the command again.

**An exception for scheduled tasks.** When someone creates a cloud scheduled task with `/schedule`, the "GitHub isn't connected" text appears as a setup note naming the repository. The task can still be created while that note is showing.